**Our developers already have autocomplete-style assistants. What did World Wide Technology's engineers find different about Claude?**

They pointed to agentic work, where the tool carries a coding task through many steps instead of suggesting code one line at a time. In Anthropic's case study, Marc DeSantis, Senior Director responsible for the AI Center of Excellence at World Wide Technology (WWT), said the coding tools WWT's engineers had tried before were falling short, while Claude could work as an agent. Speaking of WWT's February 2026 start, when Claude Opus 4.5 had shifted engineers' expectations, he said: "We can actually start to use agent coding, and not just line-by-line autocomplete." That difference quickly made Claude one of the engineers' preferred tools.